At a video production studio, editors keep signing in to Claude Duet for Mac with personal accounts out of habit, then wonder why their work chats are missing. The studio's admin, Lena, wants company Macs to accept only accounts from the studio's own Claude organization.

The `forceLoginOrgUUID` key does this. With it set, only users in the listed organizations can sign in. Lena puts the key in a configuration profile for Claude Duet's preference domain, `com.anthropic.aibo.macOS`, lists the studio's organization, and deploys the profile to the Macs.

Two conditions matter when she tests it. The value counts only when the profile enforces it. Sign-in limits also apply the next time the app opens, so she should quit and reopen Claude Duet before judging the result. On Team and Enterprise plans, Claude Duet must also be on for the organization.